An engineer building a language-tutoring app got Claude working from his team's development AWS account last month. He has now signed up a fresh production account, created a workspace and set up IAM permissions, and he wonders whether an account-level switch is still missing.

One is. Claude Platform on AWS places a gateway between his application and Anthropic. That gateway calls `sts:GetWebIdentityToken` on the server side to mint a JWT (JSON Web Token), which it then forwards to Anthropic. The STS capability behind this call is named outbound web identity federation, and every AWS account starts with it disabled. It is enabled once for each account, so turning it on in development did nothing for production. With credentials for the production account, he runs:

```bash
aws iam enable-outbound-web-identity-federation
```